**From a finished design to a live release**

Two cofounders of a recipe-sharing startup have agreed on a design for their next feature. Lucia writes the code, and Ben handles releases from a handwritten checklist that he follows step by step every Friday. Both want to spend less time on the mechanical parts.

Claude Code, a coding agent that reads a repository, edits files, and runs commands, assists with both jobs. In the Build stage of the development lifecycle, it helps implement code, write and execute tests, and create commits and PRs (pull requests), which is Lucia's work. In the Deploy stage, it helps automate CI/CD (continuous integration and delivery), configure environments, and manage deployments. Ben can ask Claude Code to help turn his checklist into CI/CD automation, while Lucia asks it to implement the feature, test it, and create the pull request.